**Running a release older than 3.0.0?**

Installs below release 3.0.0 can't use the Claude Enterprise MCP tunnel check instructions when the tunnel is from the research preview. In that situation, either upgrade from research preview or contact your Anthropic account team. To find out whether the restriction concerns you, open the tunnel's page in claude.ai. If it lacks a **Connect tokens** section, or displays a **Beta token** or a **Beta** badge, you have a research preview tunnel.